**Glossary: keys and roles for Anthropic's analytics APIs**

**Product analytics APIs.** Anthropic has two, the Claude Code Analytics API and the Claude Enterprise Analytics API. Both are listed under the Admin API reference, but they are distinct APIs whose keys differ in type, place of creation, and creator. The Claude product that an organization manages determines which one fits.

**Console Admin API key.** This key looks like `sk-ant-admin01-...` and is what the Claude Code Analytics API requires. It is created on the Admin keys page of the Claude Console (https://platform.claude.com/keys/admin-keys). It cannot call the Claude Enterprise Analytics API.

**Organization admin.** This role creates the Console Admin API key. The organization must have access to the Admin API. For Claude Console organizations on the Claude API, the Claude Code Analytics API is free.

**Analytics API key.** The name refers to an Enterprise Admin API key, made in claude.ai, that has the `read:analytics` scope. It works with the Claude Enterprise Analytics API and with the Usage and Cost Analytics API.

**`read:analytics`.** This scope is selected while creating an Analytics API key. Admin API endpoints for members and invites, among others, require other scopes on the Enterprise Admin API key.

**Primary owner.** No other role in a Claude Enterprise organization can turn on the Analytics API or create Analytics API keys. On the claude.ai API settings page (https://claude.ai/admin-settings/api-access, **API** under **Organization settings**), the owner turns on the **Analytics API** toggle, clicks **Create key** under **Keys**, names the key, selects `read:analytics`, clicks **Create**, and saves the displayed secret in a secrets manager.

**Holding both keys.** An organization on both the Claude Platform and Claude Enterprise can provision one key of each type and use each analytics API for its own data.